**Q: One of our jobs ran across first and second shift on the same day, so its work order shows up twice in output. I assume the claude-for-manufacturing plugin's consolidated dataset won't call that a duplicate?**

That assumption holds. The `production_output` tab has a grain of one row per work order per shift per production day, and each row records qty good, qty scrap, shift and production day. Your two rows differ by shift, so they are two legitimate records. A duplicate key, which the contract files as mismatch class 8, arises only when two rows share the same grain: same work order, same shift and same production day. The tab joins on production work order and part.